Owen's script gives a role five permissions. The first attempt timed out, the script retried, and his log now shows some permissions being added that the role already held. He starts hunting for a duplication bug, but the feed is working as designed. In Anthropic's Compliance API, `rbac_role_permission_added` is recorded once for every permission a request asks to add to an RBAC (role-based access control) custom role, including any the role already had. `rbac_role_permission_removed` mirrors this, with one activity per permission a request asks to remove, including any the role already lacked. The purpose is that a retry still leaves a complete audit record.

```
GET /v1/compliance/activities?activity_types[]=rbac_role_permission_added&activity_types[]=rbac_role_permission_removed
```

Owen therefore treats each entry as a permission that a request named, and he stops counting entries as the number of permissions that really changed.